**I'm new to Claude for Manufacturing. If there's no CAD connection, how can rfq-to-quote get features to estimate from?**

Claude offers a hand-entered feature list in place of the Fusion model. It arrives prefilled from what intake already read: the drawing for path C2 (drawing only) or path B (drawing plus a different prior part's model), or the written text for path A (text specs only). Each feature carries its view, zone and reading basis. The estimate is emitted with these values:

```
origin: hand_entered
cad_backend: none
document_integrity: not_applicable
```

The list then goes to Gate 3, the estimator's confirmation checkpoint, exactly as a model would. Once the estimator has confirmed it, the feature path derives hours from it.